**Q: Where does my code actually go when I use Claude Code? Does it pass through someone else's servers, and is it used for training?**

Claude Code itself runs on your own machine. When it needs the model to respond, it sends context to Anthropic's API for inference (running the model on your input), and no third-party servers sit in that path. On training, the answer is tied to the plan: under the Enterprise plan, your code and prompts aren't used to train models. That statement is specific to Enterprise, so if you're on a different plan, check the data usage page at code.claude.com/docs/en/data-usage and don't assume it carries over.